Between 6,000 and 8,000 words of an initiation report built with Anthropic's initiating-coverage skill are meant to be carried over from earlier work. Those words are the company research written in Task 1, known as "Company 101" content. The instruction to Claude reads "Copy all Company 101 content from Task 1 verbatim (6-8K words)," and it appears in the final reminder of the Task 5 (Report Assembly) workflow, found in the equity-research plugin of Anthropic's financial-services repository on GitHub.